An agency developer named Fatima has an MCP client that starts translation jobs on a server and receives an ID for each one. She wants to hear about the one job her user is watching and assumed that updates would start arriving by themselves.

Under the MCP Tasks Extension (SEP-2663, created 2026-04-27, Final), the client has to ask first. Each job is a task, and its pushed updates are `notifications/tasks` notifications. To begin listening, the client sends a `subscriptions/listen` request (see SEP-2575) and lists the task IDs of interest in `params.notifications.taskIds`, an optional array of strings:

```typescript
export interface SubscriptionsListenRequest extends Request {
  method: "subscriptions/listen";
  params: {
    // Other existing fields...
    notifications: {
      taskIds?: string[];
      // Other existing fields...
    };
  };
}
```

Fatima's client must also declare the `io.modelcontextprotocol/tasks` extension capability, or the server returns an error. Later protocol changes are found in the current MCP specification.